Two processes can edit the same agent in Claude Managed Agents (beta), and each caller chooses how a conflict is handled. With an unconditional update, whichever write comes last wins. With optimistic concurrency, a request whose stated version does not match gets an HTTP 409. The choice rests on one optional UpdateAgent field: send `version` (>= 1) to `POST /v1/agents/{agent_id}` for the check, or leave `version` out to skip it.